**What would you check first when auditing error recovery in a Claude streaming client?**

I'd check two things. First, whether the client relies on the SDK's built-in message accumulation and error handling. Message accumulation means assembling stream events into a full message; in the Python SDK, `stream.get_final_message()` returns the complete `Message` object. Second, whether it accounts for content types. A Messages API response can hold multiple content blocks, such as `text`, `tool_use` and `thinking`. Tool use and thinking blocks cannot be partially recovered, so recovery resumes from the most recent text block. Also confirm that interrupted streams with structured outputs or strict tools are discarded and re-sent, not continued.